A penetration tester is probing a Claude Tag gateway built on anthropics/claude-tag-wif-gateway-sample. If the gateway trusts two token issuers, she wonders, could a token signed with one issuer's key claim to come from the other?

The sample prevents this. It selects the key set by the token's `iss` (issuer) claim, so a key published by one issuer never verifies a token that names another.

For each accepted issuer, the gateway reads the discovery document and fetches keys from the `jwks_uri` named in it:

```
<issuer>/.well-known/openid-configuration
```

By default the only accepted issuer is `https://identity.anthropic.com/agents`. The gateway accepts only ES256 signatures, so a token using a different algorithm fails as well. She can read the key fetching in `gateway/jwks.py` and the algorithm allowlist in `gateway/constants.py`.